`/resume [session]` brings back an earlier Claude Code conversation. Pass a session's ID or its name as the argument and Claude Code resumes that conversation directly, or run it to open the session picker and choose from a list. Background sessions, meaning sessions detached to keep running without occupying your terminal, are listed in the picker too and carry the marker `bg`. The alias `/continue` does the same thing.

```text
/resume
```